# Design note: why MCP elicitation defaults are an optional schema field

**Context.** Elicitation in the Model Context Protocol (MCP) lets a server ask the user to fill in fields described by a schema. This note covers the reasoning in SEP-1034 (created 2025-07-22, Final), which is kept as a historical record; the current MCP specification holds the authoritative requirements.

**Problem.** Defaults were limited to `BooleanSchema`. Servers could not offer sensible starting values for text inputs, numbers or enum selections, and that added overhead for users, who had to enter obvious information manually.

**Motivating case.** An email reply tool shows the cost. Written without elicitation, it needs `recipient_list` and `cc_list` parameters, and an empty list leaves it unclear whether the caller wants no recipients or the default ones. With elicitation the tool takes just `thread_id` and an optional `content`. Its code finds the participants in the original thread and offers them as defaults, which requires that string fields can carry a default.

**Decision.** Three considerations shaped the result:

1. Precedent came first. `BooleanSchema` already had `default?: boolean`, so the other primitive schemas gained the same kind of field and no new mechanism was created.
2. Backward compatibility made the field optional.
3. Client implementations were to remain simple. The working implementation displayed defaults with about 10 lines of code.

**Consequence for implementers.** The obligation on a client depends on what it supports. One that handles defaults SHOULD pre-populate its form fields with them, and one that does not MAY disregard the `default` field altogether. A server author cannot assume that every client will show the suggested values.